A glossary entry for a translation tool used by a comic-book distributor says: "Our key: locks all records, no exceptions." The engineer who wrote it asks a teammate to check it against how Claude Platform works, and the last two words turn out to be wrong.

Customer-managed encryption keys (CMEK) encrypt stored data, yet Anthropic may preserve specific records under its own Anthropic-managed encryption in three narrow cases:

* Anthropic is required by law to retain the records.
* There is an exigent risk of serious harm.
* Section D.4 of Anthropic's Commercial Terms of Service has been violated, or the equivalent terms in another applicable agreement between the customer and Anthropic.

The corrected entry lists these three cases. It also notes that each preservation generates a Compliance API Activity Feed event with a reason code, which gives the team a way to see when an exception was used.